**I review prompts for my team. What information should a good opening line give Claude?**

Look for three things: the action to take, the thing to create, and the key constraints. A clear and direct first line, meaning a plainly worded instruction that starts with an action verb, conveys all three immediately.

The Claude Academy course "Claude with Amazon Bedrock" shows this with "Generate a one-day meal plan for an athlete that meets their dietary restrictions." It breaks down as follows:

- Action: generate
- Output: a meal plan
- Constraints: one day, for an athlete, considering restrictions

During a review, try labeling the same three parts in each opening line to see which are missing.